To begin a new piece of work while Claude is still tending a pull request, move to another folder, for example a second clone of the same repository, and start a separate Claude Code session in it. The reason is that a watch started by `/ship` or `/steward` edits files in the same checkout as you. Leave that first checkout on the pull request's branch, don't close its session, and don't let the computer sleep.